**Reference passage: the four tools of the MoSPI MCP server and the data behind them**

MoSPI's MCP server, listed in the Claude marketplace, connects AI assistants to India's national datasets. It provides four tools, and their names are numbered as steps from one to four.

| Step number | Tool name |
|---|---|
| 1 | `step1_know_about_mospi_api` |
| 2 | `step2_get_indicators` |
| 3 | `step3_get_metadata` |
| 4 | `step4_get_data` |

The names follow a visible pattern. The first refers to knowing about the MoSPI API. The other three share the word `get` and name indicators, metadata and data, in that order. The tool named for data, `step4_get_data`, has the highest number of the four.

On the origin of the figures, the marketplace listing makes a single claim that covers everything the server offers: "All data comes directly from the Ministry of Statistics and Programme Implementation (MoSPI), Government of India, via the eSankhyiki portal." That statement names the ministry as the origin of the data and eSankhyiki as the portal through which it passes.

The datasets span a range of subjects. Trade, environment, energy, health and higher education are among those named, along with industrial production, employment, inflation and GDP, and the listing indicates that there are more.